On a newsroom's shared engineering laptops, Amira wants to stop locally running tool servers that people add themselves, while leaving hosted ones reachable. She has no central server list and doesn't plan to build one.

The Claude Desktop on 3P key `isLocalDevMcpEnabled` fits. When it is `false` and `allowedPluginMcpServers` is unset, Code sessions receive managed policy made of an `allowedMcpServers` list together with `allowManagedMcpServersOnly`. The list admits remote MCP servers and some of the organization's plugins' local servers. This happens whether or not `managedMcpServers` is set, so Amira needs no managed entries.

Local (stdio) servers that users define on Claude Code's side are refused. She must leave `allowedPluginMcpServers` unset for this mapping to hold. The policy outranks user and project settings, but a separately deployed Claude Code policy can replace it.